**Getting type errors and symbol lookups in Claude Code**

For Claude Code to see type errors and warnings after every edit, and to fetch a symbol's definition, references, and type information when it navigates code, a code intelligence plugin for the language must be installed. Without one, the LSP (language server) tool is inactive. The feature, called code intelligence, adds little to context. Looking up a symbol often takes the place of reading files broadly, which can reduce overall context use.